**Declared callbacks compared with stubbed callbacks in BotDelegate.h**

In the Linux Video SDK session-join example of the Zoom plugin (anthropics/knowledge-work-plugins), the C++ class `BotDelegate` overrides the callbacks of `IZoomVideoSDKDelegate` in two styles. One group is declared in `BotDelegate.h` without a body. The other group consists of stubs, overrides written inline with an empty body, `override {}`, under the comment "Minimal stubs for required callbacks".

The user events belong to the declared group. All four receive an `IVideoSDKVector<IZoomVideoSDKUser*>* userList`, and they differ in the helper that comes first:

| Callback | First parameter |
|---|---|
| `onUserJoin` | `IZoomVideoSDKUserHelper*` |
| `onUserLeave` | `IZoomVideoSDKUserHelper*` |
| `onUserVideoStatusChanged` | `IZoomVideoSDKVideoHelper*` |
| `onUserAudioStatusChanged` | `IZoomVideoSDKAudioHelper*` |

Host and manager events are declared as well, but each takes a single user in place of a list. `onUserManagerChanged` and `onUserNameChanged` receive only an `IZoomVideoSDKUser*`, while `onUserHostChanged` receives an `IZoomVideoSDKUserHelper*` before the user.

Raw audio is split across the two styles. Under the comment "Audio raw data (optional)", the header declares `onMixedAudioRawDataReceived(AudioRawData*)` and `onOneWayAudioRawDataReceived(AudioRawData*, IZoomVideoSDKUser*)`, and both names appear a second time among the stubs. A third audio callback exists only as a stub:

```cpp
virtual void onShareAudioRawDataReceived(AudioRawData*) override {}
```

The stub group is the larger of the two. It covers sharing, live streaming, cloud recording, chat, the command channel, live transcription, phone invites, camera control, proxy handling, SSL certificates, multi-camera streams, network status and failed canvas subscriptions.